Learners who want suggestions matched to the way they work can have Claude itself pick out courses or learning paths for them. The suggestions come from Claude Academy, Anthropic's educational offering at academy.claude.com for learning to use AI effectively. Getting them from Claude is a matter of installing the Claude Academy Skill, as Anthropic explained on August 20, 2026.